**A Windows status line that fails silently in Claude Code**

When a Claude Code status line on Windows shows nothing and no error is visible, look at the path separators. With Git Bash installed, a path such as `C:\Users\username\script.mjs` reaches the script runner with its separators removed, since unquoted backslashes act as escape characters in that shell. The command then fails without a visible error. The fix is in the `command` field of the `statusLine` setting: rewrite the path as `C:/Users/username/script.mjs`, or begin it with `~`, which stands for the Windows home directory.